The Impact Assessment Document is the output deliverable of the Optimization Function Selection skill in Anthropic's bio-research plugin, a skill that helps scientists articulate how a project should be evaluated. The skill tells Claude to produce it as a 2-page document. Page 1 is headed Framework and Scoring, and page 2 is headed Communication and Alignment.